**The `spend` table**

In the Claude apps gateway, the `spend` table stores period-to-date spend counters, kept per principal and measured in cents. A principal is a developer, identified by the OpenID Connect (OIDC) `sub` that the identity provider assigns. The `admin.spend_retention_months` setting controls how long the data is kept, and its default is 13. An hourly sweep enforces the window. Written out at its default in `gateway.yaml`:

```yaml
admin:
  spend_retention_months: 13
```